**How do I set Claude Office add-in attributes for many users at once?**

Prepare a `users.csv`. The first column is the user principal name (UPN), and the remaining column headers are attribute keys. An empty cell skips that attribute for that user.

```
upn,gateway_token,gcp_region
alice@acme.com,sk-live-aaa,
bob@acme.com,sk-live-bbb,europe-west4
carol@acme.com,,europe-west4
```

With the `update-user-attrs` command of the `claude-for-msft-365-install` plugin, a script next to the CSV then sends one Microsoft Graph PATCH per user and non-empty key. On macOS or Linux the script is `apply.sh`. Run it with `bash apply.sh`, because its `read -a` array syntax is bash-only and breaks when pasted into zsh. On Windows the script is `apply.ps1`, which uses `Import-Csv` to read the header as the schema and runs as `.\apply.ps1` in PowerShell.